**Hi all, I changed the system prompt mid-session on purpose, sent the beta header, and Claude flagged nothing at all. Is the check broken?**

First see whether your history holds a `thinking` block. The prefix check compares each thinking block with the content before it, so a history with no such block gives `input_transformations` nothing to list, even with the `thinking-binding-controls-2026-08-01` header in place.

With adaptive thinking (`"type": "adaptive"`), a model such as `claude-opus-5-6` can skip thinking on an easy prompt. Choose prompts that make Claude think, like "How many positive integers below 500 have exactly 6 positive divisors?", and verify the first response in Python:

```python
assert any(block.type == "thinking" for block in response.content)
```

Confirm as well that your code sends those blocks back in later requests.